**Can I create an AWS SigV4 or MCP OAuth credential on a Claude Tag Bundle from the API? I've seen those types in the response schema.**

No, those two are managed in claude.ai. The Claude API's beta Create Bundle Credential endpoint takes only four values for `auth.type`:

- `bearer`
- `basic`
- `gcp_service_account_key`
- `oauth2_jwt_bearer`

A Bundle credential object can carry seven other types, all of which are managed in claude.ai: `anthropic_oidc`, `aws_sigv4`, `body_param`, `mcp_oauth`, `oauth2_authorization_code`, `oauth2_client_credentials` and `gcp_iap`. Note the similar names: `oauth2_jwt_bearer` and `gcp_service_account_key` can be created by API, while `oauth2_client_credentials` and `gcp_iap` cannot.